Whether a workload runs on Google Cloud (Claude Models on Google Cloud, Anthropic managed or Google managed), Claude Platform on AWS, Amazon Bedrock (bedrock-runtime), Microsoft Foundry (hosted on Anthropic) or the Claude API, the same ten models can reply without reasoning first. By family: Opus 5, 4.8, 4.7, 4.6 and 4.5; Sonnet 5.5, 5 and 4.6; Haiku 5.5 and 4.5. Claude Opus 5, Sonnet 5.5 and Haiku 5.5 need effort at `high` or below. The feature is turning off thinking, in the Messages API.